For an organization that routes its AI traffic through Amazon Bedrock, Google Cloud Vertex AI, Microsoft Foundry, or an LLM gateway, the Claude.ai model access settings do not determine which models show up in the Excel add-in. The platform itself and the configuration chosen by the admin supply the list. This is how model availability works in Claude for Excel whenever it connects through one of those third-party platforms.